Priya runs a small engineering team that builds agents for a logistics firm. She wants her agents to improve from their own past work, and she is unsure how to structure what they keep. Before she sketches a design, she would like to hear how the problem is framed for Claude Managed Agents.

A Code with Claude session addresses this question. Its title is "Memory and dreaming for self-learning agents", and it covers how two things, memory and dreaming, turn Claude Managed Agents into self-learning systems. The session also walks through design considerations for memory architectures, which is the part closest to Priya's decision about structure. She can watch it through the "Watch recording" link on the session's page at https://claude.com/code-with-claude/session/ldn-memory-and-dreaming-for-self-learning-agents.